Having finished the first three chapters of his course, a QA engineer still has open questions. He wants to keep the text he feeds in apart from his directions, control the shape of replies, have Claude think in steps, and teach by showing samples. He checks whether the next stage covers these.

The Intermediate level of the Bedrock Edition of Anthropic's Prompt Engineering Interactive Tutorial has four chapters whose titles match his list:

- Chapter 4: Separating Data from Instructions
- Chapter 5: Formatting Output & Speaking for Claude
- Chapter 6: Precognition (Thinking Step by Step)
- Chapter 7: Using Examples

It sits between the Beginner level and the Advanced level of the course, and each chapter includes a lesson and exercises. The tutorial is intended to be done in chapter order, so he takes Chapters 4 through 7 in sequence.